`RawData` and `FromRawUnchecked` reflect how models work in the Anthropic C# SDK: they are backed by raw JSON. The repository's contributor guide, CLAUDE.md, draws a rule from this for code that relays Claude API output into a new request. Such code should carry the raw data across. Rebuilding the content from typed properties drops fields such as `caller`, a mistake the guide titles "Losing wire data on the way back to the API."